**I mostly live in the command line. Is Claude Code something I'd use from there to hand off real work?**

Yes. Anthropic describes Claude Code as an agentic tool, meaning one to which a developer delegates tasks for Claude to carry out. Developers work with Claude directly from their terminal. The range of tasks that Anthropic names runs "from code migrations to bug fixes," so the delegated work can be anything from migrating code to fixing an individual bug. Anthropic's AI agents solutions page introduces Claude Code under the heading "Collaborate with Claude on coding tasks."